An ID that matches none of the eligibility list versions an organization can read produces an HTTP 404 from the Claude API's beta Eligibility Lists endpoints. Since a retired file also yields status 404, under the code `eligibility_list_file_retired`, the error code is what separates the two cases. For an unmatched ID, `details` is a `BetaEligibilityListNotFoundErrorDetails` object and the code is `eligibility_list_not_found`:

```
error_code: "eligibility_list_not_found"
details: BetaEligibilityListNotFoundErrorDetails
  error_code: "eligibility_list_not_found"
```